**Worked example: one stock, two screens, one write-up**

The idea-generation skill in Anthropic's anthropics/financial-services repository notes that the best ideas often come from intersections, such as a quality company at a value price due to a temporary headwind. Consider a hypothetical company with invented figures.

**Value screen.** Its free cash flow yield is 6%, above the 5% threshold, and its price/book ratio is 1.3x, under the 1.5x limit. Its price-to-earnings ratio (P/E) sits below the sector median, and its EV/EBITDA (enterprise value over earnings before interest, taxes, depreciation and amortization) is below the historical average. Insiders bought shares 40 days ago, within the 90-day window, and the dividend yield exceeds the market average.

**Quality screen.** Revenue has grown consistently for six years against a requirement of 5 or more. Margins are stable, which qualifies, as expanding margins would. Return on equity of 17% clears 15%, and insider ownership of 7% clears 5%. Debt/equity is low and free cash flow conversion is high.

**Write-up.** The skill has Claude head the idea in this form:

```
[Company Name] — [Long/Short] — [One-Line Thesis]
```

A table follows, with a value and a peer comparison for market cap, EV/EBITDA (NTM), P/E (NTM), revenue growth, EBITDA margin and free cash flow (FCF) yield. NTM means next twelve months. A thesis of 3-5 bullets then explains why the stock is mispriced, what the market is missing and which catalyst would realize the value. Key risks state what would make the idea wrong, and next steps might be a full model, deep-dive diligence or an expert call.

Passing both screens makes the company a candidate. The skill warns that screen output is not a conclusion and always needs fundamental work.